**Q: Found some `.js` files under `.claude/workflows/` in a repo. What are they, and how would I add one?**

Each `.js` file there is a Claude Code dynamic workflow: a script that the runtime executes to spawn and coordinate many subagents, which are helpers that each run in their own context window. The files load at startup when workflows are on, and each saved workflow runs as a `/<name>` command. To add one, have Claude write a workflow, then run `/workflows` in the session and save it to `.claude/workflows/`. If a saved workflow's command isn't available, check that workflows are on, since loading depends on that.